**Request counts, true tiers, and longer decimals**

Claude's legacy Usage and Cost API gave no request counts, left code execution out of usage, and labeled cost only `standard` or `batch`. A parser moving to the beta Usage and Cost Analytics API meets different data. Amounts in cents look like `"123.450000"`, with `list_amount` beside `amount`, and `service_tier` names the tier actually used. Code execution arrives in usage rows whose `model` is `null`. Counts come in `total_tokens` on usage rows and in `requests` on both endpoints, although grouping cost by `token_type` or `cost_type` leaves `requests` `null`.